**Q: Hobby project: a Claude agent that tidies my repo, runs scripts, and keeps notes for next time. What built-in Messages API tools map to that?**

Four tools cover commands, code and files:

- **Bash tool:** Claude requests shell commands, and they run in a bash session that keeps its state between commands.
- **Code execution tool:** Claude runs Python and Bash code in a sandboxed container.
- **Text editor tool:** an Anthropic-defined tool for viewing, creating and editing text files.
- **Memory tool:** Claude stores and reads information across conversations in a directory of memory files.

For your project, the text editor handles file edits, bash or code execution handles scripts, and the memory tool holds the notes that carry into a later conversation.